**How to Build a Report from Oneteam Data with Claude**

The Oneteam connector gives Claude native access to a user's Oneteam Employee Experience Platform, which makes it possible to run and analyze the organisation in natural language. These steps show one way to produce a report with it.

**Settle on the organisation.** Each tool in the connector works on one organisation, and it has to be one that you belong to. Decide which organisation the report covers before you ask for figures.

**Draw on the reporting guide.** The connector includes a built-in reporting guide, available as the `get_reporting_guide` tool. According to Oneteam, the guide walks Claude through multi-step report flows so that summaries stay accurate.

**Ask for the numbers.** The reports and analytics tools include `get_analytics`, `get_performance_report` and `get_survey_report`. Together they let Claude query:

- engagement metrics and user counts over time
- per-community statistics, a community being one of the units in an organisation's structure
- performance reviews
- survey results

**Find the relevant forms and surveys.** Claude can list the forms and the surveys in the organisation, using `list_forms` and `list_surveys`.

**Read what people submitted.** Submissions can be read as well, and `get_form_submissions` is the tool that the connector lists for forms. Answers come back resolved to human-readable values.

**Request the summary.** Once the data is gathered, ask Claude to write it up. A request might combine user counts over time with the results of one survey, or set per-community statistics beside the submissions to a form.